A nightly reconciliation report at an engineering consultancy flags a surveyor who was taken out of Claude Enterprise (claude.ai) last week and is now listed again. Nobody sent him an invite.

The explanation may lie in the company's identity provider, the system behind its single sign-on. Removing a member with the Claude Admin API's `DELETE /v1/organizations/users/{user_id}` while their identity provider account remains active leaves a way back: automatic provisioning can add them again at their next sign-in. The developer's removal routine should therefore be paired with disabling that account, which stops new sign-ins when the organization requires single sign-on.

If the identity provider manages membership through SCIM, the member can be removed only there, and the API's removal request returns 400.